Claude Models on Google Cloud (Anthropic managed) runs under its own Anthropic organization, created during setup and kept apart from any organization the company already holds. Three things from the older organization do not follow: its workspaces, its Claude Console settings, and any Zero Data Retention arrangement. A company that has such an arrangement today should treat the new organization as not covered by it.